`ugc-attribution-testing` is one of the skills in UGC Video Ads Skills - Automations.app, an instruction-only plugin in the Claude marketplace. As the plugin's listing describes it, the skill builds a measurement plan for experiments with user-generated content (UGC) video ads. The plan has clear metrics, attribution windows, conversion definitions and honest causal limits.